When a skill in a Claude plugin fails to load at the moment a user expects it, the probable cause is a vague description. Rewriting it to state what the skill does, when to use it and what it covers addresses that. Narrow scope helps as well, since a broad skill tends to activate less reliably than a focused one with a specific description. A task that crosses several areas can still be handled, because Claude combines multiple skills. The practice is to keep skills focused.